Every Monday, Henrik pastes last week's findings into the first prompt of his grant-tracking agent, because each new session starts with an empty window. The pasted block grows longer each week.

The memory tool in the Claude API replaces this habit. It lets Claude store and retrieve information across conversations through a memory file directory. Claude can create, read, update and delete files that persist between sessions, building knowledge over time without keeping everything in the context window. Tool-result clearing and compaction would not help here, since both operate only on the current context.

The tool works client-side: Claude makes tool calls for memory operations, and Henrik's application executes them locally. The API provides the tool protocol and auto-injects a system prompt that establishes memory checking, while Henrik implements the storage backend.